The `infrastructure` directory of the GitHub repository anthropics/riv2025-long-horizon-coding-agent-demo holds the AWS CDK infrastructure code that deploys the demo's Claude Code Agent. The repository, titled Long-Horizon Coding Agent Demo, was built for the AWS re:Invent 2025 demo. It is now archived and no longer maintained, with no further updates, bug fixes or security patches planned. Anyone adapting the CDK code is told to treat it as a reference starting point and not as a production-ready template.